Every time Hana deploys her recruiting firm's interview scheduler, she edits the code by hand to swap one set of Zoom keys for another. Last week she forgot, and she wants a cleaner way to move between her test app and her live one.

The testing guide in the Zoom plugin, part of Anthropic's knowledge-work-plugins repository, handles this with environment variables. It keeps two files, one per environment, and both set the same three names: `ZOOM_CLIENT_ID`, `ZOOM_CLIENT_SECRET` and `ZOOM_ACCOUNT_ID`. Only the values differ, taken from the development or the production Zoom app.

```javascript
// .env.development
ZOOM_CLIENT_ID=dev_client_id_here
ZOOM_CLIENT_SECRET=dev_secret_here
ZOOM_ACCOUNT_ID=dev_account_id

// .env.production
ZOOM_CLIENT_ID=prod_client_id_here
ZOOM_CLIENT_SECRET=prod_secret_here
ZOOM_ACCOUNT_ID=prod_account_id
```

The values shown are placeholders, and Hana fills in her real credentials. Because the variable names match, her code can read the same names in either environment.